**Q: What's a good way to open an `ant` session stream so each event is easy to parse in a shell loop?**

Trim each event with `--transform`, which takes a GJSON path, and ask for JSON lines. For a Claude Managed Agents session whose ID is in `$SID`, the Anthropic CLI's beta stream command looks like this:

```sh
exec {stream}< <(ant beta:sessions:events stream --session-id "$SID" \
  --transform '{type,text:content.#(type=="text").text,err:error.message}' --format jsonl)
```

Each event arrives as one JSON line shaped into three fields. `type` is the event type, `text` comes from the content block whose type is `text`, and `err` comes from `error.message`. The `exec {stream}< <(...)` wrapper keeps the output on a file descriptor stored in `$stream`, so a later loop can read from it. The interactive loop built on this needs `ant` 2.14.1 or later and `jq`.